**Q: What is the Clarify thing I saw in the Claude marketplace?**

Clarify is a CRM (customer relationship management) integration listed in the plugins section of the Claude marketplace, at claude.com/marketplace/plugins/clarify. Its tagline reads "Query your CRM. Create records. Ask anything." The idea is that a user connects Clarify to Claude and then works with the CRM in natural language, asking for what they need in a conversation. The listing puts the pitch this way: "Stop clicking through interfaces. Just ask what you need." The page has an "Add to Claude" button and a list of the tools that the plugin provides, such as get-records and query-data.